**I exported the Bedrock service tier variable in my terminal, but my Claude Code background sessions don't seem to pick it up. What am I missing?**

Background sessions you start from a terminal receive an exported value only when the shell that started the supervisor exported it. Exporting `ANTHROPIC_BEDROCK_SERVICE_TIER` in a different shell doesn't reach them. To cover those sessions, put the variable in the `env` block of your Claude Code settings:

```json
{
  "env": {
    "ANTHROPIC_BEDROCK_SERVICE_TIER": "priority"
  }
}
```

The valid values are `default`, `flex`, and `priority`. The tier, which trades cost against latency, applies to Amazon Bedrock Invoke API requests and has no effect on the Mantle endpoint or through a Claude apps gateway.